**`nextCursor` pages and caching in SEP-2549**

`nextCursor` marks a Model Context Protocol (MCP) list result as paginated. Under SEP-2549 (created 2026-04-09, Final), each page is an independently cacheable response with its own `ttlMs`, the time-to-live in milliseconds, and its freshness clock starts when that page was received. Servers MAY return different `ttlMs` values on different pages. They MUST, however, apply the same `cacheScope`, the field controlling who may cache, to all pages of a given list request: a `"private"` first page makes every later page `"private"`. The current MCP specification remains authoritative.